Surveyors at a construction firm attach site screenshots and multi-page drawings to their daily notes. The Rust service that forwards these to Claude has its own encoding step, which turns each file into a long text string before building the request.

That step can be deleted. The Anthropic Rust SDK (the `anthropic` crate, in beta) base64-encodes images and PDFs for the Claude API itself, starting from raw bytes. A PNG goes in a user turn next to its question:

```rust
let turn = MessageParam::user([
    ImageBlockParam::from_bytes(bytes, Base64ImageSourceMediaType::Png).into(),
    ContentBlockParam::text("What does this site screenshot show?"),
]);
```

`bytes` holds the file's unencoded contents, and the second argument states the image's media type. The `.into()` call lets the image block share the array with the text block. For the drawings, `DocumentBlockParam::from_pdf_bytes(bytes)` builds the block, with the PDF's bytes as its single argument.